**Giving Claude fixed instructions and CLI flags in a GitHub workflow**

A workflow can hand Claude its instructions directly or leave Claude to answer the trigger phrase. To supply instructions, whether ordinary text or a skill call such as `/skill-name`, set the `prompt` input of the Claude Code GitHub Action; omitting it selects the trigger-phrase behavior. To adjust how Claude Code runs with command-line flags like `--model`, use `claude_args`. Neither is required, and both belong in the `with:` block of the action's step:

```yaml
- uses: anthropics/claude-code-action@v1
  with:
    anthropic_api_key: ${{ secrets.ANTHROPIC_API_KEY }}
    prompt: "/skill-name"
    claude_args: "--model claude-sonnet-5"
```

A skill from `.claude/skills/` needs `actions/checkout` to run first.